**Taking inventory of a workspace's custom skills**

An inventory of the custom skills uploaded for Claude answers four questions per skill: what it is called, what its identifier is, which version is newest and when it was created. In the Claude Cookbook's Python notebook on building custom skills, those answers are stored under the keys `display_name`, `skill_id`, `latest_version_id` and `created_at`. The entries come from the notebook's own helper `list_custom_skills`, which takes an `Anthropic` client.

```python
all_skills = list_custom_skills(client)
print(f"Total custom skills in workspace: {len(all_skills)}")
for skill in all_skills:
    print(f"{skill['display_name']} ({skill['latest_version_id']})")
```